`bashEditDiffEnabled` (Claude Code v2.1.269 or later) controls the recording of files that change in a Git repository during a Bash command. The key is unset by default. In that state, Claude Code records changes in auto mode and in `bypassPermissions` mode when it directs Claude to edit files through Bash. A value of `true`, placed in user settings, managed settings, or `--settings` JSON, extends recording to every permission mode. For one session, the `CLAUDE_CODE_BASH_EDIT_DIFF` environment variable takes precedence over the key.